`managed-agents-2026-04-01` is the beta header for Claude Managed Agents webhooks, which have beta status on the Claude API and on Claude Platform on AWS alike. The feature is not eligible for zero data retention (ZDR), with one exception: self-hosted Managed Agents under Legacy ZDR. Sessions are stateful resources, and their transcripts persist until you delete them.